**Q: Is there a way to test the Filesystem Server on its own, without Claude Desktop, to see whether it errors out?**

Yes. The Filesystem Server is a local Model Context Protocol (MCP) server that Claude Desktop starts with `npx`, and you can run it yourself in a command line. Replace `username` just as you did in `claude_desktop_config.json`.

On macOS or Linux:

```bash
npx -y @modelcontextprotocol/server-filesystem@2.4.1 /Users/username/Desktop /Users/username/Downloads
```

On Windows:

```powershell
npx -y @modelcontextprotocol/server-filesystem@2.4.1 C:\Users\username\Desktop C:\Users\username\Downloads
```

Watch for any errors the command prints. A manual run is one of the standard checks when the server doesn't show up in Claude Desktop, along with a complete restart, a look at the configuration's syntax and paths, and the logs.